Claude Tag, the Anthropic product that adds @Claude to a channel, does not need a fresh mention for each turn of a thread it has already replied in. Anyone in that thread can answer Claude without tagging it again. In an IT help channel, this means that when Claude asks about a missing detail, the requester or another participant in the thread can respond with a plain message.